The Owner of a marketing agency's Claude Enterprise organization delayed switching on automatic misuse checks for weeks. Her fear was that dozens of skills the account teams rely on daily would all be frozen or blocked the moment she flipped the switch.

Turning on skill and plugin security scanning doesn't do that. Versions of skills and plugins that the organization already has when scanning is turned on aren't scanned, and they keep working. Each one stays as it is until an upload, edit, or sync replaces it, and that next version is scanned.

This cuts both ways. Her teams see no interruption, but an older skill that still works hasn't passed a scan. When a copywriter later edits the brand-voice skill, that edit is the first version Claude scans, and the update can't be used until its scan passes or ends in a warning.